**Q: When I create a Workspace with Anthropic's beta Workspaces API, my client sends null for any privacy option I haven't filled in. That should be fine, shouldn't it?**

It isn't allowed. The object involved is `BetaInferenceDataPrivacyCreateParam`, and a member of that object cannot be null. When you have no value for a member, omit it from the request instead of sending null, so your client needs to drop those keys.

As for its purpose, `BetaInferenceDataPrivacyCreateParam` specifies where the Workspace's retained inference data goes, where its transcript copies go, and whether Anthropic's human review applies. Workspaces are created with `POST /v1/organizations/workspaces` in the beta organization API on the Claude platform.